**We're adding Outcomes and Credentials to an existing Managed Agents integration. Any header changes?**

*Agents and sessions already run fine through our own HTTP layer against the Claude API. Memory is on the roadmap too.*

Outcomes and Credentials need no change. In the Claude Managed Agents beta, Outcomes, Multiagent, Vaults, Credentials and Deployments are all enabled by `managed-agents-2026-04-01`, the header your agent and session requests already send.

Memory Stores is the feature to plan for, since it has a header of its own: `agent-memory-2026-07-22`. On memory store endpoints that value replaces `managed-agents-2026-04-01`, and a request with both returns a 400, so your HTTP layer must swap headers there. The request that attaches a memory store to a session is a session call and stays on `managed-agents-2026-04-01`.